**We wrote the custom tool ourselves, so permission checks don't apply to it, right? I figured those were only for the agent's other tools.**

They apply. In Claude Managed Agents, which the Java SDK exposes under `client.beta()`, a custom tool call arrives as an `agent.custom_tool_use` event, and your code runs the tool and sends back the result. Before running anything, read the event's `evaluated_permission`, which is the permission decision for that call.

When the value is `ask`, the call needs a confirmation first. Confirm it, then run the tool, then send the result. Running the tool ahead of the confirmation skips the gate. When the value is `deny`, do not run the tool and do not answer the call. Writing the tool yourself removes neither rule.